**Giving Claude access to Salesforce records**

An organization that wants Claude Desktop to work with its Salesforce records needs two pieces: Salesforce's hosted MCP server and Salesforce's plugin. Claude Desktop already includes the plugin's marketplace among its preconfigured plugin marketplaces. Admins can configure both pieces through managed configuration, meaning MDM or a bootstrap server, or they can use the **Desktop 3P** pages of the Enterprise Admin Console. This integration is the Salesforce plugin setup for Claude Desktop.